When a delegated task depends on data held in another app, or on an action taken inside that app, Claude Cowork reaches the app through a connector, the link between Claude and a user's apps and services. When the need is instead better results on a specialized kind of work, Claude dynamically loads a set of instructions for it, and that instruction set is called a skill. Both are key capabilities of Claude Cowork, Anthropic's agentic product for knowledge work on paid plans.